An overnight import job crashes on a missing value. It loads records of Claude artifact exports sent to other applications, and the data engineer had declared the destination column as required.

The records are `claude_artifact_sent_to_partner` activities from the Compliance API endpoint `GET /v1/compliance/activities`. On this activity, `partner_mcp_directory_server_id` is typed `optional string or null`. It holds the tagged ID of the partner's MCP directory listing (the listing's public ID), where a partner is a third-party application in Claude's connector directory. The value is what the member's Claude app reported when it sent the file, and it is absent when the app did not report a valid listing ID.

The fix is to make the column nullable and file those sends under an unknown destination. Even when an ID is present, it is not independently verified, so the engineer should treat it as the app's report.